# Self-test: programs and cloud links for Claude user profiles

These exercises concern platforms that attach user profile IDs (one per end customer) to Claude requests and use Anthropic's Verification Portal.

**Exercise 1.** A Go service needs to know whether Enterprise Frontier Safeguards applies to a customer. Where does it look?

*Answer.* It retrieves the user profile and reads `Efs` inside `Programs`. Go and C# use these capitalized names, along with `Cyber`, for what is otherwise `programs`, `efs` and `cyber`. Each program has a key, and every profile includes every key.

**Exercise 2.** Your profile-creating organization is on Claude Platform on AWS. How does an admin begin linking a cloud account?

*Answer.* Through the Claude Console. They sign in from AWS with the **Admin** role and click **Open Verification Portal** on the Grants or Programs page, platform.claude.com/settings/grants. For other organizations, an admin or owner of the organization that creates the profiles goes to **Linked accounts** at `portal.anthropic.com`.

**Exercise 3.** An owner started a link, and a colleague who manages IAM in the Google Cloud project followed the portal's instructions. Is the link finished?

*Answer.* Not yet. The owner, as the person who started it, goes back to the portal to complete verification. The link is complete once the project shows as **Linked**. AWS accounts follow the same sequence.

**Exercise 4.** A project on Claude Models on Google Cloud (Google managed) serves 40 end customers. What can linking it do to their data retention?

*Answer.* After the platform's company accepts zero data retention (ZDR) terms, the link can give ZDR to all 40. The platform can't unlink the project on its own.